Having more ideas than the bandwidth to execute on them has always been the situation at one global trading firm, according to a quotation about its use of AI agents. The quote continues that agents like Claude have "dramatically improved our velocity, multiplying the impact each person can have." These words close Anthropic's case study on Jane Street.